**When a label lists no dose for the child**

An over-the-counter label may have no dose for a given child's age or weight, or it may say the product should not be used. Claude Fable 5.2 and Claude Opus 5.6 can be set up to tell the person exactly that and send them to their doctor or pharmacist. Where a dose does appear for the age and weight, the models report it along with any direction on the label to ask a doctor. The setup consists of adding the model's medication dosing block (`<medical_guidance>`) to the system prompt.